The manager-report skill in the Common Room plugin sets a limit on how Claude presents individual sales reps: "Don't score, rank or compare named reps." Two kinds of output remain acceptable under that rule. Team totals are fine, and so are raw counts for each rep, provided the reps are listed alphabetically and the list is not sorted by any metric.